When a listed folder on an SSH host stopped working in Claude Desktop's Code sessions after 2026-12-01, one thing to check was whether the folder was a symbolic link. Version 18.19841.1 changed `allowedWorkspaceFolders` on SSH hosts, and entries that were links could fail as a result. The remedy is to follow the link to its destination and put the project folders found there in the list.